A freelance developer reviews a short agent prompt that a client wrote for a Claude Code plugin. It says "Be helpful", then "Analyze the code and provide feedback", then "Provide a report". He needs to explain what is wrong with it.

Each line matches one of the three common pitfalls named in plugin-dev's system prompt design guide. The first is vague responsibilities: entries like "Help the user with their code", "Provide assistance" and "Be helpful" are not specific enough to guide behavior. The second is missing process steps: with only "Analyze the code and provide feedback", the agent doesn't know how to analyze. The third is undefined output: given "Provide a report", the agent doesn't know what format to use.

His notes to the client follow the guide's remedies: specific responsibilities, a clear numbered process, and a defined output format.